The cookbook's multimodal recipe, found at https://platform.claude.com/cookbook/multimodal-getting-started-with-vision, is a collection of tips and best-practice techniques for Claude vision, the ability of Claude models to take images as input. Interpreting charts and extracting content from forms are two of the tasks it addresses. It serves a different need from the Messages API reference at https://platform.claude.com/docs/en/api/messages/create, which documents the API itself and includes example calls involving images.